**I deleted a memory from the store, so why does it exist again?**

*This one surprised me! I was under the impression the store always wins. I deleted a memory while a Claude Managed Agents (beta) session was running in a self-hosted sandbox with that store attached `read_write`, and now the memory is back.*

The store doesn't win every conflict. When a memory was deleted in the store but its file was changed in the sandbox since the previous sync, the local file prevails. At the next sync, the worker (the process on your host that syncs memory) creates the memory again from that file, which undoes your deletion.

The store's version prevails in the other two conflict cases, where the memory was changed in the store and the sandbox's copy was either changed or deleted.